A vendor whose customers reach Claude on different platforms needs one route for search results (`search_result` blocks of citable text) that exists everywhere. Some customers might use Microsoft Foundry, others Amazon Bedrock or Amazon Bedrock (bedrock-runtime), others Claude Platform on AWS, the Claude API, or Claude Models on Google Cloud in its Anthropic managed or Google managed form. The API listed as Available across all seven is the Messages API.